Claude in Chrome, the browser extension that lets Claude act on websites, has two deployment options once it is enabled for a Team or Enterprise organization. With self-service, users install the extension themselves from the Chrome Web Store. With managed deployment, admins use the Chrome management tools they already have, either the Google Workspace admin console or MDM (mobile device management), to deploy the extension to specific users or groups.